Nkechi, who supports a design agency's Macs, wants to push one or two small Claude Desktop settings centrally. Staff have their own proxy and update values, and she doesn't want her profile to override them as a side effect.

Some app-behavior keys (settings that a managed profile can hold without taking over the whole configuration) make Claude Desktop take related keys from the profile alone. In Claude Desktop 18.19841.0 or later, these ten pull in no other key: `installedUpdateEnforcementEnabled`, `updateViaUpdatesHost`, `disableWslSessions`, `claudeCodeProcessWrapperEnabled`, `builtinBrowserClientCertificateHosts`, `remoteFileDownloads`, `organizationAnnouncement`, `deploymentLogo`, `disableConfigDeprecationWarnings` and `sshHostProgramsPreinstalled`.

If Nkechi's MDM profile sets only `organizationAnnouncement` and `deploymentLogo`, the app takes those two from the profile and other sources' values for other keys still apply. Before 18.19841.0, most app-behavior keys formed one group, so older installs can ignore more. Any profile still changes some behaviors on the device.